A language-tutoring app routes quick vocabulary checks to claude-haiku-4-5-20251001 and essay feedback to claude-opus-5-6. Its developer wants both kinds of call visible in the same monitoring view and wonders whether the older model will be left out.

Both are supported by OpenTelemetry tracing with the Anthropic SDK, which can emit a span (a record of one operation) for each request. The supported models are:

- Fable: claude-fable-5-2, claude-fable-5-1, claude-fable-5
- Mythos: claude-mythos-5-2, claude-mythos-5-1, claude-mythos-5, claude-mythos-preview
- Opus: claude-opus-5-6, claude-opus-5-5, claude-opus-5, claude-opus-4-8, claude-opus-4-7, claude-opus-4-6, claude-opus-4-5-20251101
- Sonnet: claude-sonnet-5-6, claude-sonnet-5-5, claude-sonnet-5, claude-sonnet-4-6
- Haiku: claude-haiku-5-5, claude-haiku-4-5-20251001

The developer upgrades to the latest Anthropic SDK and registers a tracer provider, the OpenTelemetry object that creates spans and passes them to an exporter. The existing SDK calls to both models stay the same.